For a library's catalog assistant, a developer wants Claude to be able to check whether a book is on the shelf. Their first draft describes the lookup's arguments in a long JSON string, and they already have a Rust struct holding the same field.

The beta Anthropic Rust SDK can define a tool, meaning a function Claude may ask the application to run, straight from that struct. Deriving `serde::Deserialize` and `schemars::JsonSchema` lets the `schemars` crate generate the input schema from the type and its doc comments. `Tool::for_type` creates the tool, and the params builder's `add_tool` attaches it:

```rust
// cargo add anthropic schemars serde --features anthropic/schemars,serde/derive
#[derive(serde::Deserialize, schemars::JsonSchema)]
struct CheckShelf {
    /// The title of the book
    title: String,
}

let tool = Tool::for_type::<CheckShelf>("check_shelf").description("Check if a book is available");
let params = MessageCreateParams::builder()
    .model(Model::ClaudeOpus5_6)
    .max_tokens(1024)
    .add_tool(tool)
    .messages([MessageParam::user("Is Moby-Dick in?")])
    .build();
```